# Troubleshooting a Claude for Teachers district setup

These entries cover a Claude for Teachers organization, the free Claude Enterprise organization that an administrator sets up for a US K-12 school or district.

**Two people in the district both want to apply.** A domain can have just one open application at a time. Agree on a single applicant, who should be an administrator able to accept the K-12 terms for all district staff. Contact Support about any issue with the application.

**The organization was approved, but seats haven't opened.** Check domain verification. Add the district's email domain, publish the DNS TXT record that the page displays, and click Verify. That step opens the seats and applies the free Claude for Teachers plan automatically.

**Email invitations are disabled.** This is expected once automatic account creation is on, meaning just-in-time (JIT) or SCIM provisioning.

**Staff can still create personal Claude accounts with district emails.** Turn on Restrict organization creation. It belongs to the single sign-on (SSO) step, in which you also connect the identity provider, turn on Require SSO, and turn on JIT or SCIM provisioning.

**More people are expected to migrate than there are seats.** The starting limit is 500 seats. Go to Organization settings > Members and click "Request more seats." Make sure the seat count covers everyone before you begin migrating existing accounts.

**A teacher can't export data during the 30-day migration window.** Export and download are at Organization settings > Data and privacy. A teacher who can't export should contact Support before the deadline, because an account that takes no action closes at the deadline and is deleted with its data.